**Q: I'm putting together an on-call runbook and want a direct link to our Claude API monthly cost cap. Is the Console's rate limits page the right one?**

No, that page covers a different limit. The monthly cost cap is called a spend limit, and it has its own page in the Claude Console. Link to Spend limits:

https://platform.claude.com/spending/spend-limits

A spend limit is the maximum monthly cost for your organization's Claude API usage, and every usage tier has one. The page you were considering, https://platform.claude.com/spending/rate-limits, shows rate limits, meaning the maximum requests per minute (RPM) and tokens per minute (TPM). A runbook can carry both links, labeled separately, since the Claude API enforces both kinds of limit.